**`stop_reason` and reading structured outputs**

`stop_reason` tells you whether to read the JSON from a Claude API response that uses structured outputs, the feature that takes a JSON schema in `output_config.format`. When the value is `end_turn`, read the JSON from the response's last `text` block. With any other stop reason, the JSON can be missing or incomplete. This Python code checks first, with `response` as a Messages API response:

```python
import json

if response.stop_reason == "end_turn":
    text_blocks = [b for b in response.content if b.type == "text"]
    data = json.loads(text_blocks[-1].text)
```